**Q: Our CI publishes a zip of our plugin on each build. Can Claude Code load it straight from the link so I don't download it by hand? What about two links?**

Use the `--plugin-url` flag when you start `claude` from your shell. It takes the address of a `.zip` archive, such as a CI build artifact, and Claude Code downloads the archive at startup and loads the plugin for that session:

```bash
claude --plugin-url https://example.com/my-first-plugin.zip
```

For several archives, either repeat the flag or put the URLs, separated by spaces, in one quoted argument:

```bash
claude --plugin-url "https://example.com/my-first-plugin.zip https://example.com/other-plugin.zip"
```

Point `--plugin-url` only at archives you control or trust.